A manufacturer's maintenance-manual chatbot stores data in an S3 bucket outside `us-east-2`. Its cloud engineer wants to see Anthropic taking on the roles that grant access to the bucket and starts searching the logs in the bucket's own region, which is the wrong place for this check.

For Enterprise Frontier Safeguards (EFS), a beta feature on Claude Platform on AWS, open **Event history** in AWS CloudTrail in `us-east-2`, even if the bucket is in another region. Look for `AssumeRole` calls into the IAM roles that your setup created.

Every one of those calls should come from the Anthropic AWS account named in your setup file. The Claude Console's setup files name account `804820989669`. The engineer compares each caller against that account and contacts the Anthropic account team if another caller appears.